**Briefing for buyers: what stays in your hands**

When you run a sourcing event with the `supplier-quote-request` skill from the Claude for Manufacturing plugin, steps 8 to 10 take you from a released request-for-quote (RFQ) package to the incoming bids. The skill is designed to draft, track and compare. You send every email and make every decision. It does not award business, and it does not treat a supplier who has gone quiet as having dropped out.

**Expect supply risk to come first.** A commodity is single source when its row in your approved-suppliers table is marked that way, or when it has exactly one approved supplier. Claude is told to count this in code from the table instead of relying on the note alone, and to flag it loudly and first. The most serious version is when the only approved source is the implicated supplier, and the skill says to state that before the package.

**The implicated supplier is your call.** If the event was triggered by a supplier-caused flag, the implicated supplier is the incumbent on the candidate list. The list tells you that inviting it back is your decision and leaves the decision open.

**You receive one draft per supplier.** Each is addressed to that supplier only, because placing every bidder in To or CC would reveal the competitors' names to all of them. You attach the RFQ package yourself; the email refers to it by title and revision.

**`SENDABLE` describes readiness.** The label appears on an email only when nothing holds that draft, and it means the draft is ready for you to send. It never means an email was sent. If a supplier's address is missing, you will see `[recipient: not on file]` in its place, since the skill forbids inventing one.